Designers at an animation studio build their own plugins and pass them to teammates in claude.ai. A developer wants a digest of newly shared and unshared plugins, but filtering the event log for names starting with `claude_plugin` shows no sharing at all.

Sharing is recorded under different names. On the Compliance API Activity Feed of a Claude Enterprise organization, shares given or withdrawn in claude.ai appear as `role_assignment_granted` and `role_assignment_revoked` events. The digest's filter needs both.

For the present state, the Plugins API offers `GET /v1/organizations/plugins/{plugin_id}/shares`, which shows who a member has shared their own plugin with. That resource is read-only. The developer can use the two feed events for the history of changes and the endpoint for the current list.